A chat bot for the IT channel at a veterinary-clinic group should post whenever a clinic's Claude organization joins or leaves the parent. Right now someone notices by accident and updates a pinned message.

The Compliance API gives the bot two methods. One is to relist `/v1/compliance/organizations` periodically and compare the `uuid` values with the previous pass. Each pass must follow `next_page` through every page; stopping early would make existing organizations look as if they had gone.

The other is to watch the Activity Feed, which surfaces membership events through four activity types:

- `org_deletion_requested`
- `org_deleted_via_bulk`
- `org_parent_join_proposal_created`
- `org_join_proposal_decided`

Paging differs between them: the organization list takes the `next_page` token as `page`, while the Activity Feed uses `before_id` and `after_id` cursors. Relisting needs a Compliance Access Key with `read:compliance_org_data`.